Olumide, the sole maintainer of a media streaming server, wants to know when an audit will need his input so that he isn't away at the wrong moment. He is running the Default Attack Surface Reduction stage of the attack-surface-analysis skill in the Claude Security plugin for Claude Code. Two of its pause conditions call for his judgment. First, Claude is told to pause and ask when a reachability trace, the recorded code path from an entry point, cannot be completed but the candidate code ranks high on complexity times exposure. Second, it is told to pause when a gate, a patch restricting reachable code, cannot avoid changing behavior for some non-default configuration. In that case Claude is to ask whether Olumide is aware of the tradeoff, and the gate's patch is delivered with a `waiting-` name.